**What can go inside an MCP sampling message?**

Text, an image, audio, a tool call and a tool result are the five kinds of content that a Model Context Protocol (MCP) sampling message can contain. In the schema they are `TextContent`, `ImageContent`, `AudioContent`, `ToolUseContent` and `ToolResultContent`. The union that gathers these five is called `SamplingMessageContentBlock`. It was deprecated in protocol version 2026-07-28 under SEP-2577, and the specification keeps it for no less than twelve months.